Test fixtures for a theater ticketing platform's Slack provisioning service cover one wording of the "something else changed it" failure, and the reviewer asks whether others exist. There are three. In the Claude Tag API (beta, Claude Enterprise organizations only), the `409` channel setup error `slack_channel_set_up_settings_conflict` carries one of these messages:

```text
the settings changed while this request ran; read them again and retry
```

```text
the place was removed while this request ran; read it again and retry
```

```text
the channel changed while this request ran
```

"Place" means a channel or workspace. All three share one code in `error.details.error_code`, so a single branch handles them: no setting was stored apart from the reply mode exception, the returned channel ID isn't reliable, and the setup request is sent again if still needed.